**Q: Our developers all pick different effort levels in Claude Code. Can I, as admin, fix one for the whole org?**

Yes. Claude Code 2.1.340, released December 8, 2026, added a setting named `lockedEffortLevel` so that admins can lock the effort level for their organization. It was added to managed settings, the settings an organization's admins control, so that is where you set it. Because the setting arrived in 2.1.340, check which version your developers have installed:

```
claude --version
```